Customers of a moving company describe their furniture and get a written estimate from the Claude API. The developer wants estimates sooner, multiplied out every pairing of his speed ideas, and found that testing them all would swamp any budget.

No real eval can afford a full cross of every lever (speed change) with every other, so the measured latency search for the Claude API goes in stages, per workload. After the plan is agreed and the current setup is timed, the measuring follows this order:

1. Measure caching.
2. Sweep model, effort and thinking together, treating each mix of the three as one configuration.
3. Measure every other change once.
4. Try combinations, which are sets of changes switched on together, on the best configurations.

The developer drops the multiplication table and tests combinations only on the configurations that did best in the sweep.